**Q: I installed Claude Code through npm ages ago and now it shows a deprecation notice. What does it want me to do?**

The notice dates from Claude Code 2.1.15, released January 21, 2026, which added a deprecation notification for npm installations. It was aimed at people in your position, whose copy of Claude Code came from npm.

The action it pointed to was running this command:

```bash
claude install
```

Users who wanted other options were directed to the Claude Code setup guide at https://code.claude.com/docs/en/setup. So if your habit or your team's notes still treat npm as the standard way to install Claude Code, use `claude install` or one of the options in the setup guide instead.